**Should our gateway forward its `Authorization` header to the Claude API along with the key?**

*I assumed an extra header would be harmless. The client is PHP.*

Strip it. The Claude API expects one credential for each request, so a gateway that receives both its own token and an API key should remove its `Authorization` header before forwarding the request.

On the client side, Anthropic PHP SDK v1 throws `\InvalidArgumentException` if you pass `apiKey` and `authToken` together. Pass the gateway token as `authToken`, as in `new Client(authToken: $token)`, and add the `X-Api-Key` header in a middleware, leaving out any `withoutHeader` call. The gateway then receives both values, and only the key continues to the API.